**Q: We use Vertex AI with Workforce Identity in the Enterprise Admin Console. What's the checklist for getting Claude Code developers signed in?**

For in-app Workforce Identity sign-in (**Vertex AI** with **Workforce Identity** on the **Connection** page), check four things:

- **Version:** Claude Code 2.1.345 or later. Earlier versions need each developer's own Google Cloud credentials.
- **Account:** developers sign in through your identity provider, with an account that your workforce pool gives access to your project.
- **Network:** the terminal must reach your identity provider and `sts.googleapis.com`, and the browser must reach your identity provider.
- **Registration:** if **Workforce Identity sign-in flow** is `browser` or empty, register the redirect URI for the terminal. With `broker`, Claude Code signs developers in only after you allow browser sign-in.